**The tool schema in follow-up requests (Claude API)**

The tool schema, the definition of a tool that is given to Claude, belongs in the follow-up request that returns a tool result. This holds even though Claude probably won't need to call tools again at that point. The conversation history in that request contains tool references, namely Claude's tool use block and the developer's tool result block, and Claude needs the schema to understand them.